**Q: Say the clocks can't be reconciled. I assume Claude is meant to do a rough match and add a caveat?**

No. When time alignment cannot be verified, the `root-cause-capa` skill in the Claude for Manufacturing plugin tells Claude to refuse to correlate. It rules out both falling back to approximate matching and softening the refusal with a hedge.

The skill's illustrative example shows the reasoning. A historian export carries naive timestamps, and the plant's context block records a 47-minute skew between the historian and the MES that has not been re-checked since the export path changed. The sample reply says: "A 47-minute error is larger than the window I'd be reasoning inside, so any correlation I drew would be unsafe."